**Click or automatic: choosing the right mechanism**

Whether an email operation waits for a click or runs by itself decides what it is called in Anthropic's Email Agent Demo. If it fires automatically in response to an event, it is a listener. If it runs only after the user clicks it in the chat interface, it is an action. The clickable, user-triggered kind is what the `action-creator` skill builds, and the skill's instructions name this trigger as the key distinction between the two.